**Deck or spreadsheet? Which should I request from Claude Cowork for a competitive comparison?**

Request both, and name each format in the prompt, because sales uses them for different jobs. The PowerPoint deck is what the team presents. The Excel matrix, a feature-by-feature table, is what they filter when a prospect asks about one specific feature. One sentence in your prompt covers the two outputs:

```text
Output a PowerPoint deck for sales and an Excel workbook with the feature-by-feature matrix.
```

When you have given Claude access to a working folder in the Claude desktop app, both the deck and the matrix are written back to that folder.